**What do I have to delete from a Claude Opus 4.x request body so Claude Opus 5.6 accepts it?**

It depends on which version you're leaving. Coming from Claude Opus 4.6, 4.5 or 4.1, remove any thinking budget and remove the sampling parameters `temperature`, `top_p` and `top_k`, because Claude Opus 5.6 rejects all of them. Thinking is always on in Opus 5.6, so omit `thinking` or set its type to `"adaptive"`.

Coming from Claude Opus 4.5 or 4.1, also remove prefill, which means ending `messages` with an assistant turn that you started yourself. Claude Opus 5.6 rejects that too. Leaving any of these in a Messages API request can return a 400 error.